A junior developer has been asked to add a new endpoint to a Zoom-backed Express service, and he can't see how his handler is supposed to get hold of the credential. The service follows the Zoom plugin's Server-to-Server OAuth with Redis example from Anthropic's knowledge-work-plugins repository. There, the `tokenCheck` middleware runs before the handler, puts the token on the request object and then calls `next()`:

```javascript
req.headerConfig = {
  headers: {
    Authorization: `Bearer ${token}`
  }
};

next();
```

The object has the shape of an axios request config, so handlers pass it directly to axios:

```javascript
const response = await axios.get(
  `${ZOOM_API_BASE}/users`,
  req.headerConfig // Token from middleware
);
```

Here `ZOOM_API_BASE` is `https://api.zoom.us/v2`. His handler doesn't read Redis or build an `Authorization` header; it supplies the URL and `req.headerConfig`.